**Q: If I want to try `claude-sonnet-5-6` in place of `claude-opus-5-6`, do I need a second self-hosted environment in Claude Managed Agents?**

No. The model isn't a property of the `self_hosted` environment. You configure it on the agent, so changing models is an agent-level choice, and the environment only acts as the work queue that your worker serves. A session names both an agent and an environment, and the agent supplies the model.

Self-hosted sandboxes (beta) support every Claude model available in Managed Agents. That covers both models you named, along with `claude-fable-5-2`, `claude-mythos-5-2`, `claude-haiku-5-5` and `claude-haiku-4-5-20251001`, among others. Claude runs on Anthropic's side whichever one you select, and your worker runs the tool calls.